# Lecture notes: `anthropic_skill` among the Managed Agents resource types

The Anthropic Terraform provider sets up Claude Managed Agents through resources that you create once and that persist across sessions. They land in whichever workspace the provider acts in. Grouped by purpose, the types are:

- **Agent and runtime:** `anthropic_beta_agent`, `anthropic_beta_environment`
- **Scheduled deployments:** `anthropic_beta_deployment`
- **Authentication with vaults:** `anthropic_beta_vault`, `anthropic_beta_vault_credential`
- **Agent memory:** `anthropic_beta_memory_store`, `anthropic_beta_memory`
- **Skills:** `anthropic_skill`

The skill type is a useful lens on three rules.

**Naming and beta headers.** Seven of these eight names contain `beta_`, and each such type calls a beta API. When a beta header is needed on every call to that API, the provider attaches it without any configuration from you. A header beyond those, for instance one that a single argument depends on, goes in the type's `betas` argument, provided the type offers that argument.

**Destroy.** Running `terraform destroy` on a skill deletes it together with every version it has. Environments, vaults, vault credentials and memory documents are also deleted. A memory store is deleted unless it has been archived. Some resources have deletion protection, on by default, and while it is on, destroy stops with an error instead.

**Roles.** On the Claude API, a login acts with the role of the person who signed in. Skills are the strictest case: a login needs at least a developer role merely to read them. Memory stores and memories sit at the other end and ask for no developer role at all. A personal key scoped to one workspace does not escape its owner's role either, and that limit covers skills and reading environments.